Picture an attestation change whose activity lands in your SIEM (security information and event management system) only after a rule has already run. A window based on `created_at` could pass over it, since the Compliance API Activity Feed can deliver activities late. Selecting everything you stored since the last completed run picks it up. That is why Security posture detection rules, unless one says otherwise, use your storage time, called `stored_at` in Anthropic's samples. The sample queries do not print this range.